**Is this a bug? Streaming with Claude Opus 5.6 and `"display": "summarized"`, and no summary shows up until the thinking is over.**

That is the expected timing. A thinking summary is the readable account of Claude's reasoning that the Messages API puts in each thinking block when you request it:

```python
thinking={"type": "adaptive", "display": "summarized"}
```

Summaries can be shown in a stream, but on Claude Opus 5.6 and Claude Sonnet 5.6 the summary arrives after the reasoning ends. On these two models it serves as a look back at how Claude reached its answer, and it can't act as running commentary during the wait. If you want something on screen while Claude is still thinking, use thinking titles, which supply a short status line for that period.